**I was planning to build a new role on the fly whenever an outage starts, so the responder gets extra permissions in Claude Enterprise. Is there a tidier pattern?**

Do the setup ahead of time instead. Pre-provision an incident-responders group whose custom role grants the broader access. When an incident opens, the only remaining step is adding the member, and they stay in the group just for the duration. In the Python SDK's `beta` namespace:

```python
client = anthropic.Anthropic()

member = client.beta.organization.rbac_groups.members.add(
    "rbac_group_01UvWxYzAbCdEfGhIjKlMn", user_id="user_01AbCdEfGh"
)

print(member.user_id, member.rbac_group_id)
```

The first argument is the group's ID, and the response returns `user_id` and `rbac_group_id`. This pairs with a temporary spend cap raise through the Spend Limits API, and both changes get rolled back when the incident closes.